A 1.1x price applies to requests restricted to US inference on Claude Models on Google Cloud (Anthropic managed). The workspace's geo settings there can be read but not edited, so the restriction is made request by request. Any call that leaves it out falls back to the default, `"global"`. To keep a given call in the US, pass the value `"us"` in that call's `inference_geo` parameter.